An audit table with one row per scheduled run of a Claude Managed Agents deployment needs a key that stays constant across the run's webhooks. The top-level event `id` identifies one event, so it cannot join a `deployment_run.started` delivery to the matching `deployment_run.succeeded` or `deployment_run.failed`. The value shared by those events is `data.deployment_run_id`. To fill in the rest of the row, retrieve the deployment run itself, which holds `session_id` when the run succeeded and `error.type` plus `error.message` when it failed.